Hassan works in procurement at a retailer that has already committed to a level of spending with Anthropic. A team wants to adopt an outside tool that uses Claude, and he asks whether that usage can count against the amount the company has committed.

It can if the tool supports linked billing on the Claude Platform, which Anthropic launched in beta on November 17, 2026. Customers link to a platform through Anthropic's hosted flow. After linking, they have two ways to pay: draw down from their existing Anthropic commitment, or pay as they go. Hassan's company can take the first route, so the tool's Claude API usage billed to the company comes out of its commitment. A customer can also choose pay as you go.